**What lies behind an ID like `file_011CNha8iCJcU1wXNR6q4V8w`**

A string such as `file_011CNha8iCJcU1wXNR6q4V8w` is a Files API file ID on Claude Platform. To show a user what the file is called and how many bytes it takes up, for instance after an Agent Skill generates a report, request the file's metadata.

```python
info = client.files.retrieve_metadata(file_id="file_011CNha8iCJcU1wXNR6q4V8w")
print(info.filename)
print(info.size_bytes)
```

The Anthropic Python SDK method that provides both values is `client.files.retrieve_metadata`.